**What members see while an MCP tunnel changes on a single Docker Compose host**

From a member's side, a change to an MCP tunnel in Claude Enterprise either leaves a window in which the host takes no new tool calls, or it doesn't. The method that the operator uses decides which.

With the ordinary deploy, the `tunnel-client` container stops, and then it and `mcp-proxy` are created again. A stopping tunnel client refuses new requests and allows open calls up to 60 seconds to end. New requests to the host wait on two events: those calls finishing, and the replacement client connecting. That interval is the gap.

The no-gap method removes the interval through overlap. The operator starts a second Compose project from the same directory, the first project goes on serving, and the first project is stopped only at the end. The method has preconditions. The tunnel has to be under its tunnel client limit, the MCP servers can't use the first project's Docker network, and `docker-compose.yaml` may hold only the `setup`, `mcp-proxy` and `tunnel-client` services, with no `name`, `networks`, `ports`, `container_name` or named volume. Missing any of these sends the operator back to the deploy with a gap.

Overlap has a consequence for members: the new project is never a private staging copy once its tunnel client is up. From the moment that client connects, a member's call can land on either project, and this comes before the operator's test.

Because either project can answer, the operator keeps making tool calls from Claude and reads the new project's proxy log, where `NEW` holds that project's name:

```bash
docker compose -p "${NEW:?}" logs mcp-proxy
```

The test is passed when this log shows `request completed` with status `200` or `202` and none of the calls has failed.